`user_define_outcome` is an event that can appear in the `initial_events` list of the Anthropic Terraform provider's `anthropic_beta_deployment` resource. It has three attributes, all optional. `description` is the task specification, stating what the agent should produce. `max_iterations` counts the eval→revision cycles before giving up, and `rubric` says how to grade the outcome.

```terraform
user_define_outcome = {
  description    = "A report.md of yesterday's orders."
  max_iterations = 5
  rubric         = { text = { content = "Every order is listed." } }
}
```